**Where does the Claude Code self-hosted runner keep the host config it gives to sessions?**

*Sessions start with config from my host. Is there a setting for where the runner stores that copy?*

There is: `--host-config-snapshot <mode>`, or the environment variable `SELF_HOSTED_RUNNER_HOST_CONFIG_SNAPSHOT`. At startup the self-hosted runner takes a snapshot of the host config directory and seeds each session from it. The mode decides where that snapshot lives:

- `disk`, the default, keeps a copy in a runner-owned directory under `--base-dir`.
- `memory` keeps the whole snapshot on the heap, capped at 64 MiB.

The flag requires Claude Code v2.1.271 or later. The runner is the process that executes Claude Code cloud sessions on your hosts in a self-hosted environment, a public beta on Team and Enterprise plans.